Adding a trigger or actions to a workflow, creating an analytics tile and retrieving analytics metadata by entity name are four operations named in tools that Claude can use with a connected Deel account. For workflows, the trigger goes with `add_workflow_trigger` and the actions go with `add_workflow_actions`. For analytics, the tile goes with `create_analytics_tile` and the metadata goes with `get_analytics_metadata_by_entity_name`. They are supplied by the Deel plugin, which appears in the Claude marketplace.